The **File verdict timeout (ms)** field bounds how long Inference hooks (Claude Enterprise) wait for a verdict in the beta file checks. It takes 1 to 10,000ms and defaults to 10,000ms. Sending the file frame to your AI security server is part of the measured exchange, and a verdict past the limit counts as an unreachable server. The field sits under **Check files** and is editable even with that switch off. Click **Save changes** or press Enter; the new value reaches every Anthropic server in about a minute.